Forty lines of hand-written dictionary code track which text fragment belongs to which content block in a Python home-renovation estimator. The estimator shows live replies from Claude Managed Agents using event deltas (beta, header `managed-agents-2026-04-01`), and its author wonders whether the code is needed.

Every SDK that supports event deltas includes an accumulator helper that handles the `index` bookkeeping (`Index` in C# and Go). Python's is `accumulate_managed_agents_event`, and the caller keeps a map of previews by event `id`:

```python
preview = accumulate_managed_agents_event(
    previews.get(event.event_id), event
)
if preview is not None:
    previews[event.event_id] = preview
```

That snippet runs on each `event_delta`. The manual pattern is for custom bookkeeping, and it works in every language: apply it to the generated event types, hold preview text in a temporary map keyed by `(event_id, index)`, and treat the buffered `agent.message` as the record.